**What does "zero data retention" actually mean for Claude Code? Is literally nothing kept?**

Zero Data Retention (ZDR) for Claude Code is offered to qualified accounts on Claude for Enterprise. With ZDR enabled, the prompts you send and the model's responses in a Claude Code session are processed in real time, and Anthropic does not store them once the response has been returned. There is one exception to "nothing kept": Anthropic may retain them where that is needed to comply with law or to combat misuse. The guarantee is also about prompts and responses specifically. Some other data, such as account emails and seat assignments, is still retained under standard policies even when an organization has ZDR.